**Sign in again** is the button that reconnects Claude Desktop after a Claude for Government session has ended, such as after the inactivity period that the agency sets. Selecting it opens the browser. The user finishes signing in there, and Claude Desktop then reconnects. The user's chats stay on their computer through this process.